**"Not found," though the plugin is listed**

A game studio's tools programmer listed a plugin as `levels` in the studio catalog, while the plugin calls itself `level-tools`. An artist sees a teammate run a skill prefixed with `level-tools`, tries to install under that name, and gets:

```
Plugin "level-tools" not found in marketplace "studio"
```

The catalog is a Claude Code plugin marketplace. Each plugin in it has an entry `name` in `marketplace.json`, which users type before `@` to install, and a manifest `name` in the plugin's `plugin.json`, which prefixes its skills. When the two differ and someone installs by the manifest name, Claude Code reports `Plugin "<manifest-name>" not found in marketplace "<marketplace>"`.

The fix is to keep both names the same. The programmer changes the entry's `name` to `level-tools`, and `claude plugin install level-tools@studio` then matches the entry.